# Troubleshooting: An AI Model Gave an Out-of-Date Answer

**Symptom.** You asked an AI model about your field, and the answer describes a tool, standard or leadership team as it used to be.

**Likely cause.** This pattern is staleness. A generative AI model gets its knowledge only from training data, and that knowledge is frozen at a date called the knowledge cutoff. With no tools available, the model cannot see anything that happened afterward.

**Rule out related failures.** Claude Academy's AI Capabilities and Limitations course names four characteristic knowledge failures:

- *Staleness:* the information predates a change.
- *Uneven coverage:* some topics are well-stocked and others are thin.
- *Inherited bias:* the training data shapes what counts as "default" or "normal."
- *Source amnesia:* the model cannot attribute where its knowledge came from.

If nothing about the topic changed recently, one of the other three may explain the problem better.

**Confirm the diagnosis.** Choose a change that you can verify yourself, such as a tool release, a revised standard, a regulation update or a change of leadership. Ask the model about it and note which of three things happens: it mentions its cutoff, it states the older information as though it were current, or it declines to answer.

**Fix.** Give the model access to information it was never trained on. Web search, retrieval and tool use exist for exactly this purpose. Retrieval covers RAG (retrieval-augmented generation) and MCPs (connections that use the Model Context Protocol).

**Compare.** Enable web search, ask the same question again, and set the two answers side by side to see what retrieval changed.